**Q: I'm calling Claude on Google Cloud's Vertex AI. If it figures out the right date for my appointment, it'll go ahead and remind me then, right?**

No. Working out the date and creating the reminder are two separate jobs, and Claude has no built-in mechanism for the second. Claude Academy's course "Claude with Google Cloud's Vertex AI" states this about Claude generally, not about a single model version: Claude doesn't know how to set a reminder. Even with a correctly calculated date, nothing gets scheduled unless you provide a way to do it. In the course's reminder project, that way is a custom tool for setting a reminder, which Claude uses to create the future notification.